**Simulators still running after they should have shut down**

Simulated iPhones or iPads that the desktop app booted can outlast their usual shutdown time because one of Apple's tools was open then. Whether they stop later depends on which tool it was. With Apple's Simulator app running, the desktop app never shuts them down. With only Device Hub (Xcode 27's simulator manager) running, they stop once it quits, but only if the desktop app remains open; quitting the desktop app first leaves them on. Claude Code Desktop on macOS applies this rule to its iOS Simulator pane, which is in public beta.